Asked to convert a telescope vendor's entire web storefront to a new framework, an agent on Claude Sonnet 5.6 converts two templates, reports progress and stops. The developer is ready to rewrite the system prompt and tool descriptions. The only recent change was a 20,000-token allowance for the job.

That allowance is the first suspect. It is a task budget, the beta Messages API feature set in `output_config.task_budget` with the `task-budgets-2026-03-13` header. When the budget is clearly insufficient, and 20,000 tokens for multihour agentic coding is such a case, Claude Sonnet 5.6 might decline the task, scope it down aggressively, or stop early with a partial result rather than start work it cannot complete.

Raise `task_budget.total` before debugging any other parameter. A lasting value comes from the agent's actual task-length distribution, not from a fixed default.